**Briefing for payer reviewers: pended cases and overrides**

Reviewers working with the Prior Authorization Review Skill from Anthropic's anthropics/healthcare repository receive draft recommendations on prior authorization requests and decide whether to accept them. The skill's rubric, `references/rubric.md`, explains both why a case may arrive as PENDING and how a reviewer may change the result.

The default policy, Lenient Mode, is built to request additional information instead of denying, with approval reserved for requests that are clearly supported. Two situations in the rubric have no definite defect in the submission behind them. When no coverage policy is found for a request, the listed action is "PENDING or continue", because the case may need manual policy research. When a case is simply unclear or uncertain, PENDING serves as the default safe choice, used where a determination can't be made.

Overrides take place in the part of the skill that the rubric calls Subskill 2. Four changes are listed as allowed, each with its own condition:

- **PENDING → APPROVE** is allowed if sufficient documentation has been received.
- **PENDING → DENY** is allowed with clinical justification.
- **APPROVE → DENY** is allowed and requires justification.
- **APPROVE → PENDING** is allowed and requires justification.

According to the skill's README, the AI never recommends DENY in default mode, so under Lenient Mode a denial comes from a user's override. The README adds that users may accept, reject or override any recommendation with documented justification, and that the payer organization remains fully responsible for all final authorization decisions.